Gathering user feedback in one spot and sorting it by category let the Claude Code team spot common themes and begin acting on them by the close of an evening. The occasion was an October gathering of Claude Code community members at the team's office, reported by Kevin Martin on December 16, 2026. Claude added each guest's comments to a single artifact as they came in. Martin files this under the heading of a temporary catch-all, a type of ephemeral artifact.